**Ctrl+Z dropped me back to the shell**

Tomás deleted half a sentence while typing a prompt in Claude Code and pressed Ctrl+Z to get it back. He landed at his shell prompt instead. Claude Code had been suspended, and running this resumes it:

```
fg
```

The shortcut moved across three releases:

- Version 1.0.33 (June 24, 2025) added prompt input undo on Ctrl+Z and on the vim `u` command.
- Version 1.0.44 (July 7, 2025) changed Ctrl+Z to suspend Claude Code and moved undo to Ctrl+U.
- Version 1.0.45 (July 10, 2025) moved undo again, to Ctrl+_, which avoided breaking existing Ctrl+U behavior and matched zsh's undo shortcut.

Tomás checks `claude --version` and sees 1.0.45, so Ctrl+_ is the key that restores his deleted text.